An IT lead at a regional theater group keeps getting requests from staff for new tools: ticketing one week, donor mail the next, seating charts after that. He wonders whether he has to add a separate connection to Claude for every service before he even knows which services are worth using.

Jentic's listing in the Claude marketplace draws a contrast on exactly this point. It says, "Every other connector adds a single integration. This one adds the ability to find thousands." That is Jentic's claim about itself. A connector here is an add-on that links Claude to an outside service. Jentic's pitch is that it works as a search layer over more than 10,000 APIs, so the IT lead could add it once and use it to look for candidates each time a new request arrives.